Sofia has been posting chat reminders telling her newsroom's developers to ignore the older Opus rows in Claude Code's model menu. Their deployment on Amazon Bedrock pins Fable, Opus, Sonnet, and Haiku, and she wants the menu to show just those.

On Bedrock and Google Cloud's Agent Platform, the `/model` picker can list versions older than the pinned ones. To hide them, Sofia adds the `modelPicker` key to managed settings, sets `replaceBuiltInOptions` to `true`, and lists the rows to show in `options`:

```json
{
  "modelPicker": {
    "replaceBuiltInOptions": true,
    "options": [
      { "model": "fable" },
      { "model": "opus" },
      { "model": "sonnet" },
      { "model": "haiku" }
    ]
  }
}
```

Hiding a row doesn't block the model. A user can still select a hidden model by its ID, for example with the `--model` flag. If Sofia needs a model blocked, she has to restrict model selection instead.